**Q: I assume the privacy-legal triage skill writes a long memo justifying its classification. Is that how it works?**

It's much shorter than that. The use-case-triage skill in Anthropic's claude-for-legal repository asks Claude for 1-3 sentences of reasoning, and what those sentences cover depends on the classification. For PROCEED, they explain what makes the activity safe under current policy. For a result that requires a privacy impact assessment (PIA) or a data protection impact assessment (DPIA), they explain what creates the obligation. For STOP, they identify which specific policy commitment or principle is in conflict. The skill's job is to determine whether an assessment is needed and on what terms, and the plugin's separate PIA generation skill writes the assessment itself.